Amara maintains a quiz generator on TypeScript Agent SDK 0.2.x. It must look at Claude's first answer, decide whether the question is too easy, and only then ask for a harder one. She notices that the existing code does this check in plain sequence, between two calls.

That layout comes from the V2 session API, which split a turn into two distinct steps. `send()` dispatches the message, and `stream()` streams back the response. Because the two were explicitly separate, it was easier to add logic between turns, such as processing a response before sending a follow-up. Amara's difficulty check sits after the `stream()` loop ends and before the next `send()`.

V2 is no longer supported and was removed in TypeScript Agent SDK 0.3.142. With `query()`, the replacement, multi-turn logic is restructured around an input generator.